A data analyst who writes Python is adding a method to her MCP (Model Context Protocol) client class to fetch documents from a server. She copied a method body from a colleague, and it refers to two names, `AnyUrl` and `json`, that her file never defines.

The `read_resource` function, which reads an MCP resource (data a server exposes for use in prompts), needs two imports at the top of the Python file:

```python
import json
from pydantic import AnyUrl
```

Each has one job. `AnyUrl` comes from `pydantic` and wraps the resource URI string before it is passed to the MCP session, as in `AnyUrl(uri)`. The `json` module parses resources whose content is JSON, through `json.loads(resource.text)`. With both lines added, her method has what it needs to request a resource and decode the reply.